A Model Context Protocol (MCP) client that receives error code `-32010` cannot infer from the number what went wrong. Under specification 2026-07-28, receivers MUST NOT attach a specific meaning to any code from `-32000` to `-32019`, with `-32002` (resource not found in earlier versions) as the sole exception. Developers are likewise barred from allocating new codes there, and a new implementation SHOULD NOT use them. The specification calls this block legacy, because implementations allocated its codes before the policy existed.